`IZoomVideoSDK`, the root object of the Zoom Video SDK for Windows, carries six session and lifecycle methods at Level 1 of the hierarchy documented by the partner-built Zoom plugin in anthropics/knowledge-work-plugins. Two of them return an error code, two return a pointer to the session object, one returns nothing and one returns a boolean.

```
initialize(params)      → ZoomVideoSDKErrors
joinSession(context)    → IZoomVideoSDKSession*
leaveSession(end)       → ZoomVideoSDKErrors
addListener(delegate)   → void
getSessionInfo()        → IZoomVideoSDKSession*
isInSession()           → bool
```